Time limits on tool calls remain in force when a Claude Managed Agents session uses async tools (beta). The feature lets the agent go on working while a call runs, but each call keeps the time limit it has. There is one exception to this rule: calls that run as MCP Tasks.